A script that reports on all of its Claude Managed Agents sessions can leave the cursors of the beta Sessions API to the SDK. Python code writes `for session in client.beta.sessions.list()`, and Go code calls:

```go
client.Beta.Sessions.ListAutoPaging()
```

Both forms are the SDK's auto-paginating iterator, which keeps following `next_page` until every session has been visited. Backward movement is outside what it does: returning to a previous page requires taking the response's `prev_page` cursor and passing it manually as `page`.